CLUE (Claude Looks Up Evidence), Anthropic's detection and response platform, was built with Claude Code by the Detection Platform Engineering team while the team also handled its day-to-day work. A proof of concept was running in a day. Design documentation, development steps and implementation were finished within a week. Jackie Bow, the team's technical lead, described Claude Code as "both a design partner and collaborator."